**Once Canto's engineers got faster with AI, did the old product process become the bottleneck? I've seen that happen elsewhere and wondered if it applied.**

Yes. In Anthropic's customer story, Canto CEO Wain Kellum said that as 3X engineering productivity started to spread, a product development lifecycle that had been very good began to get in the way, and many of its steps had become bureaucracy. The choice was to slow engineering down or speed everything else up, so Canto developed a new AI-driven product development lifecycle. Kellum said Canto found it did not have to trade speed for quality, but only under conditions: redesign the workflows, let AI tools do much more of the work, and completely rethink job responsibilities and how Product and Engineering partner.